The runbook of a wedding-planning marketplace ends every server change with the words "restart the containers." An engineer who has just created a signing key, published its public keys, edited `docker-compose.yml` and updated the settings file wonders whether that line applies here.

It doesn't. This work is the first setup of the agent identity issuer in self-hosted Claude Managed Agents, which lets the server sign short-lived tokens naming each agent. In the Docker Compose stack, the last step replaces the restart with this command, run from the Compose file's directory:

```bash
docker compose up -d
```

Two cases follow another route. A server on Kubernetes uses the procedure for applying a change to the settings file. The same procedure applies after a change to the settings or key files alone.